**In the Claude for Manufacturing plugin, does the breakdown-to-next-report skill convert the diagnosis into some other format before it goes into the production report?**

No. The chain's first member skill, `breakdown-diagnosis`, emits a downtime record in exactly the shape that the second member, `daily-production-report`, consumes, and no transformation step sits between them. That shape is defined in the shared contract file `../../shared/contracts/downtime-record.md`, which the skill tells Claude to read. The breakdown-to-next-report skill treats this handoff as the place where things can go wrong, and titles the topic "The handoff is the chain's whole risk." The record that leaves the diagnosis step is the record that the report reads.